Every time a retail business analyst needs figures from a new system, he files a ticket and waits for an engineer, because he cannot build the data flow himself. Maia, Matillion's AI assistant powered by Claude, is aimed at this gap. The user describes what they need in plain English, and Maia builds a production-ready data pipeline from that description. Anthropic's Matillion case study lists self-service for non-engineers among the results: business analysts can build data infrastructure that previously required specialized engineering expertise. For this analyst, the task becomes stating clearly which data he wants and what should happen to it, and Maia builds the pipeline on Matillion's data integration platform.